**I'm new to Claude Code and tried adding a plugin marketplace at work. It refused and said `No external marketplaces are allowed.` What does that sentence actually mean?**

It means your organization's allowlist of marketplace sources is empty. A marketplace is a catalog that Claude Code installs plugins from, and administrators can restrict them with a managed setting called `strictKnownMarketplaces`, which lists the permitted sources. When the `Marketplace source '<source>' is blocked by enterprise policy` message goes on to say `No external marketplaces are allowed.`, that list has no entries in it.

With an empty allowlist, the message has no permitted alternative for you to pick, so trying a different external marketplace won't help. Ask your administrator to allow the source you need in `strictKnownMarketplaces`.